**`inferenceGatewayOidc` is a consent-required key**

`inferenceGatewayOidc`, the deprecated but still working Claude Desktop on 3P key that defines an external identity provider for gateway sign-in, carries the "Consent required" label. When a bootstrap server (a server that returns configuration to the app) delivers the value, it applies only after the user approves it, unless machine-scoped device management set that server's address. The `trustBootstrapDelivery` key overrides this default. Values placed in an MDM profile, the local configuration file or the Enterprise Admin Console apply without approval.